The MCP Progressive Disclosure Working Group measures success over three horizons. Short term, it aims for documented consensus on requirements and an evaluation of existing approaches. Medium term, it aims for a clear recommendation on whether to adopt a convention, a protocol extension, or both. Long term, the target is a grouping convention that is interoperable across Model Context Protocol servers and clients.